**Q: I'm working through one tricky bug in Claude Code and want a different effort level only for this session. Can the slider do that?**

Yes. Run `/effort` with no arguments to open the effort slider, move to the level you want, and press `s`. That key triggers `effortSlider:thisSessionOnly`, which applies the focused effort level to this session only. You need Claude Code v2.1.257 or later for this action.

If another key suits you better, bind the action in the `EffortSlider` context of `~/.claude/keybindings.json`, which the `/keybindings` command creates or opens. Here `o` is bound to it:

```json
{
  "bindings": [
    {
      "context": "EffortSlider",
      "bindings": {
        "o": "effortSlider:thisSessionOnly"
      }
    }
  ]
}
```